**Q: My Claude plugin bundles an expenses connector. I described its skill as "Instructions for the expense workflow." Good enough?**

Rewrite it. Claude decides when to load a skill from its `description` line, so describe the situations a user would be in instead of summarizing the file. The skill lives at a path such as `skills/file-expense/SKILL.md`, with `name` and `description` frontmatter followed by steps that name the connector's tools:

```markdown
---
name: file-expense
description: File an expense report. Use when the user mentions a receipt, reimbursement, or expense, or asks to submit spending for approval.
---

To file an expense:

1. Read the amount, date, merchant, and currency from the receipt.
2. Call the expenses connector's `create_report` tool with those fields.
3. Reply with the report number and its approval status.
```

The folder name matches the skill's `name` field.